**What should approval memory do when the tab isn't on a normal website?** *Thinking of a missing URL or some non-web scheme. Experienced dev, building on Claude's browser toolset.*

The documented `confirm` example (browser toolset, beta, Python and TypeScript SDKs) remembers nothing for such tabs. With no web origin, meaning the URL is absent or its scheme is neither `http` nor `https`, it puts the question to the person on every gated call and returns before touching its approval set. `page` is the tab URL and `ask_user()`/`askUser()` is your own prompt function:

```python
if page is None or urlsplit(page).scheme not in ("http", "https"):
    return ask_user(question)
```

```typescript
const scheme = page === undefined ? undefined : URL.parse(page)?.protocol;
if (scheme !== "http:" && scheme !== "https:") {
  return askUser(question);
}
```

The TypeScript comparison includes the trailing colon, while the Python one doesn't.